Thousands of scanned delivery receipts reach a grocery wholesaler's back office as text each day, and a developer must pull the supplier name and total from each one. The manager's only instruction is "something fast and cheap."

On the Claude API, "fast" and "cheap" both resolve to Claude Haiku 5.5, model ID `claude-haiku-5-5`. So do "haiku", "haiku 5.5" and any attribute phrasing such as "newest haiku" or "latest haiku". Claude Haiku 5.5 is the current Haiku, the fast, low-cost model for high-volume, latency-sensitive work such as extraction, classification and routing. It has a 1M context window and 128K maximum output. It costs $0.10 / $0.50 per MTok (million tokens) when the prompt is 100K tokens or fewer, and $0.50 / $2.50 above that, so short receipts fall in the lower tier.